# Briefing: the Framer plugin in the Claude marketplace

**What it is.** Framer has a plugin listed in the Claude marketplace on claude.com. Its purpose is to let users design Framer websites, update them and publish them from a chat with Claude.

**What it can change.** The marketplace listing names four kinds of work on a site:

- Creating pages that use the site's existing styles and components.
- Adjusting layouts.
- Updating copy, meaning the written text on the site.
- Managing CMS collections, where CMS stands for content management system.

The first item bears on sites that already have a design, because the listing describes new pages as being made from styles and components that are already there.

**Its tools.** A tool is a named operation that the plugin makes available to Claude. The Framer plugin provides nine of them, given here in the order of the listing:

1. `exec`
2. `open_project`
3. `read_docs`
4. `view_image`
5. `list_workspaces`
6. `list_projects`
7. `create_upload_url`
8. `create_project`
9. `submit_feedback`

Three of the names refer to projects: `open_project`, `list_projects` and `create_project`. Two begin with `list_` and two begin with `create_`. None of the nine names contains the word "publish", although publishing is one of the three activities, along with designing and updating, that the listing says a user can do from the chat.